**Q: I sent `/mcp` to a background session and now its row just says "open this session to manage MCP servers". Did something break?**

Nothing broke. When you send `/mcp` or `/install-github-app` to a Claude Code background session and the agent view row shows text like that, the command needs you inside the session. Press `Enter` on the row to attach, then type the command a second time at the session's own prompt.

If you only need to reconnect, enable or disable an MCP server, you can skip attaching. Open the peek panel with `Space` and send one of these:

```
/mcp reconnect <server>
/mcp enable <server>
/mcp disable <server>
```

Agent view is in research preview, so its interface may change.